An intern starting a new meal-planning app copies a request from an old internal project. The request gives Claude a fixed number of tokens to reason with before it answers, and she asks whether that's the right pattern for new work on the Claude API.

What she copied is extended thinking: thinking type `"enabled"` with a fixed `budget_tokens`. The API reference lists its fields as `thinking_config_enabled` on `messages`. Extended thinking is deprecated. It's a setting for earlier models where adaptive thinking isn't available, such as Claude Opus 4.5 and Claude Haiku 4.5.

For a model that has adaptive thinking, such as Claude Opus 4.6 or Claude Sonnet 4.6, she should follow the migration path: move any request that sets `budget_tokens` to adaptive thinking and effort.